If Anthropic has told a company building on Claude Platform that its customers must request zero data retention (ZDR) on Covered Models from Anthropic itself, each request starts with a link that the company sends out. Every customer follows its own enrollment link and files an application, which Anthropic reviews individually, a step that may run several weeks. These customers are termed end customers, and the site where they apply is the Verification Portal (portal.anthropic.com).